**Q: Do I need to run a special service to host the public keys for agent identity, or does the self-hosted Claude Managed Agents server expose them itself?**

Neither: a static web host is sufficient, and the Managed Agents server isn't an option. The server doesn't serve the keys at the paths that receivers (the MCP servers or gateways that check agent tokens) fetch, so its address must not be your issuer URL.

The issuer URL is where you publish the public keys and where receivers download them. It must use `https://`, have no path, and have no trailing slash. `https://agents.example.com` fits, while `https://agents.example.com/` and `https://agents.example.com/keys` don't. Put it on a hostname that you can keep.